A visiting researcher logs in to a cluster where someone else installed the software long ago, and he cannot tell whether current code will run on it. The environment reference in the scvi-tools skill of Anthropic's Bio-Research plugin gives a direct test for which API generation is present:

```python
import scvi

if hasattr(scvi.model.SCVI, 'setup_anndata'):
    print("Using scvi-tools 1.x API")
else:
    print("WARNING: Using deprecated 0.x API - please upgrade")
```

The check rests on where the setup call lives. In the current 1.x API, `setup_anndata` is called on the model class as `scvi.model.SCVI.setup_anndata`, while the deprecated 0.x API called `scvi.data.setup_anndata`. If `hasattr` returns true, the installation uses the 1.x API. If it returns false, the deprecated 0.x API is in use and scvi-tools should be upgraded, which the reference does with this command:

```bash
pip install --upgrade scvi-tools
```